Getting plugins from a team's hosted Claude Code marketplace is a two-part job for each teammate: register the marketplace, then install the plugins they want by name. Registration happens in the shell and needs the location of the repository that holds `.claude-plugin/marketplace.json`. A GitHub repository can be given as `<owner>/<repo>`, or the repository URL can be passed. The command for the GitHub form is `claude plugin marketplace add <owner>/<repo>`.